A waiting tool call, one that your client or a worker has yet to answer, keeps a session's volume in place on Docker Compose deployments of self-hosted Claude Managed Agents. The volume, which holds the agent's `/workspace` files, stays for as long as the wait lasts. If a volume has been removed and the session then continues, the agent gets new clones of the session's repositories and none of the other files it had.